During code review, Owen saw that a teammate's gateway middleware checked the token's signature, issuer, audience and expiry, and then let the request through. The teammate considered the job finished.

For identity tokens that Claude Tag sends through Federated agent access, those four checks aren't enough. One issuer, `https://identity.anthropic.com/agents`, serves every Claude Tag organization, and every organization's AWS tokens carry the same audience, `sts.amazonaws.com`. A token can pass all four checks and still belong to another organization.

Only two claims say which organization a token belongs to: `sub`, the subject naming the organization and agent, and `tenant`, the Claude organization ID. Every verifier, trust policy and attribute condition must check one of them. Owen asks for a fifth check: accept only the company's own full subjects, or at minimum require the organization's **Subject prefix** or its `tenant` value. JWT libraries don't do this check for you.